Jonas found a Model Context Protocol (MCP) group working on a topic he cares about, but he has only been reading from the sidelines and cannot find the way in.

Joining an MCP working group or interest group takes three steps. First, he joins the group's Discord channel, which is named in the group's charter. Second, he attends the group's call, listed on meet.modelcontextprotocol.io. Third, he follows the group's agenda and notes thread. The fastest way in is to offer practical help: taking notes, preparing an agenda or facilitating a call. From there, Jonas can share his use cases in discussions of Specification Enhancement Proposals (SEPs) and take on working group deliverables when he feels ready.